**I keep hearing "MCP" around Claude Managed Agents. What does it actually give my agent?**
*I'm new to this and not sure whether it's a model setting or some kind of plugin.*

It is a way to plug outside systems into the agent. MCP stands for Model Context Protocol, a standardized protocol, and the MCP connector in Claude Managed Agents lets you connect MCP servers to an agent. Through a connected server, the agent gets access to external tools, data sources and services. A GitHub MCP server, for example, can expose tools such as `get_issue` and `list_issues`. The connector is in beta, under the beta header `managed-agents-2026-04-01`. You declare servers when you create the agent and supply their credentials when you create a session.